**Self-hosted sandbox workers and closed calls**

A worker in a Claude Managed Agents (beta) self-hosted sandbox can run a call even after the server has closed it. One occasion is the next time the worker claims the session. In a session with async tools, closing means that the server wrote an error result for the call, and that result doesn't guarantee that the worker skips it. Don't rely on a closed call to prevent an action in a self-hosted sandbox.